# Worked example: forecasting 1,000 long conversations on Claude Haiku 5.5

A team expects 1,000 sessions of about 45 Messages API requests each and wants an estimate for each setting of compaction at a token threshold, the feature that summarizes a conversation when its prompt reaches a trigger size. The closest measurement is Anthropic's October 21, 2026 test on Claude Haiku 5.5: a 5,000-token system prompt, 10,000 tokens of filler per user turn, one-word replies, no tools, `medium` effort and the 5-minute cache, at list prices.

| Trigger | Measured per session | Times 1,000 |
| --- | --- | --- |
| No compaction | $0.729 USD | $729 USD |
| 150,000 (the default) | $0.272 USD | $272 USD |
| 90,000 | $0.082 USD | $82 USD |
| 50,000 (the lowest allowed) | $0.075 USD | $75 USD |

Moving from the default to 90,000 removes $190 USD, and going on to 50,000 removes only $7 USD more. Claude Haiku 5.5's higher prices for prompts over 100,000 tokens explain the uneven steps. At the default, 15 of the 45 replies and all 3 summaries in a session crossed that size. At 90,000, none did, and the biggest prompt was 97,269 tokens.

Per-request figures, taken from the request after the first compaction through the last compaction, isolate the effect. The drop from $0.00605 to $0.00181 USD is about 70%. Had every prompt paid the up-to-100,000-token prices, the default would have cost $0.00206 USD and the drop would have been 12%.

The forecast holds only for sessions of this shape. Filler text kept the summaries to 184 to 640 output tokens.